**Adding one extra header for logs without retyping the token**

Ngozi's telemetry gateway wants a bearer token on every request, and its log pipeline also expects a team label. She was about to copy the token into a separate logs setting, assuming that setting would wipe out the shared one.

The copy is unnecessary in Claude Code's OpenTelemetry export. `OTEL_EXPORTER_OTLP_HEADERS` holds the authentication headers for OTLP. The per-signal `OTEL_EXPORTER_OTLP_METRICS_HEADERS` and `OTEL_EXPORTER_OTLP_LOGS_HEADERS` are merged with those general headers instead of replacing them. This differs from per-signal endpoint and protocol variables, which override the general value.

```bash
export OTEL_EXPORTER_OTLP_HEADERS="Authorization=Bearer token"
export OTEL_EXPORTER_OTLP_LOGS_HEADERS="x-team=payments"
```

With telemetry enabled, log exports carry both headers, and metric exports carry the token alone. On v2.1.217 or later, if managed settings set `OTEL_EXPORTER_OTLP_HEADERS`, Claude Code removes developer-set per-signal headers and every developer-set endpoint variable.